**Working with matter, vendor and spend data inside Claude**

Interacting with matter (legal matter), vendor and spend data from within Claude is the stated purpose of one plugin in the Claude marketplace. That data comes from an Enterprise Legal Management platform for corporate legal teams and outside counsel, and the plugin supplies the connection between that platform and Claude. Both the platform and the plugin go by the name Brightflag, and the marketplace page is claude.com/marketplace/plugins/brightflag.